An engineer at a fund administrator is setting up a managed-agent session that must hand over a spreadsheet. No Office app will be open during the session, so there is no live Excel workbook to work in. He needs the result to end up as a file.

The `xlsx-author` skill in the Valuation Reviewer plugin, listed in the Claude marketplace, handles this case. It produces a .xlsx file on disk instead of driving a live Excel workbook. The plugin's listing calls this approach "headless" and says the skill is "for managed-agent sessions with no open Office app." That condition describes his setup exactly, so he uses `xlsx-author`, and the session's spreadsheet output is a .xlsx file written to disk.